**Code written, feature still open**

An agent has just finished typing the last function of a CSV export feature but has not yet seen the export work from start to finish. The feature stays unmarked until end-to-end verification shows that it functions, and the agent does not spread its effort across other features in the meantime. A premature checkmark would hand the next session a progress log it cannot rely on. This discipline is the key principle of the multisession software development pattern for the Claude API's memory tool.